A cleanup routine for a car-rental support agent loops over old memory jobs to file them away, and it crashes with a 400 on one that is still in progress. The jobs are dreams, which Claude Managed Agents provides in research preview for reorganizing a memory store. Only a dream in a terminal state (`completed`, `failed` or `canceled`) can be archived, so an unwanted `pending` or `running` one has to be canceled first. In Python:

```python
if dream.status in ("pending", "running"):
    client.beta.dreams.cancel(dream.id)
client.beta.dreams.archive(dream.id)
```

Archiving fills in `archived_at` and leaves `status` as it was, so a failed dream still reads `failed`. Rerunning the routine is safe, because archiving an archived dream is an idempotent no-op. The step is one-way, though: no unarchive exists.